**Since IT changed a setting, Claude Code rejects all my prompts, even though my Google Cloud credentials are fine. We use in-app Workforce Identity. What happened?**

Your administrator probably turned on **Allow Claude Code to sign in with the browser instead of the Entra broker**, a switch for connections whose sign-in flow is `broker`. With in-app Workforce Identity or in-app Entra ID sign-in, that switch makes Claude Code 2.1.345 or later refuse each prompt until you sign in with `/login`. Your own Google Cloud or Azure credentials no longer sign model requests. One exception applies: a computer whose managed settings set a cloud credential keeps that credential.